A web researcher wants Claude to open a few random Wikipedia articles and describe them, but he does not want the agent touching his desktop while it works.

Anthropic's computer-use-best-practices quickstart, in the claude-quickstarts repository, can run browser-only. Setting `CU_ENABLE_COMPUTER_USE_TOOLS=false` in front of the command disables the `computer` tool entirely, and that is the tool that provides screen control. The web task is left to the browser tools, which drive a headless browser through Playwright:

```bash
CU_ENABLE_COMPUTER_USE_TOOLS=false python -m computer_use \
  "Navigate to https://en.wikipedia.org/wiki/Special:Random three times, \
   take a screenshot each time, then summarize what you saw."
```

The variable goes before `python -m computer_use`, and the task follows as a quoted string. The quickstart is a macOS-only reference implementation for instructional purposes, and it strongly discourages running the agent outside a virtual machine.